A platform engineer has been asked to get the firm's court-monitoring agent running and needs the exact commands. For the `docket-watcher` managed-agent template in Anthropic's anthropics/claude-for-legal repository, he exports four environment variables and runs the deploy script:

```bash
export ANTHROPIC_API_KEY=sk-ant-...
export TRELLIS_MCP_URL=...
export COURTLISTENER_MCP_URL=...
export GDRIVE_MCP_URL=...
../../scripts/deploy-managed-agent.sh docket-watcher
```

The three URL variables locate the MCP connectors through which the agent reaches outside data. `TRELLIS_MCP_URL` and `COURTLISTENER_MCP_URL` must point at his deployment's endpoints, with whatever authentication his platform requires. Trellis covers state trial courts, and CourtListener / PACER covers federal courts. `GDRIVE_MCP_URL`, or a substitute, points at wherever the firm's jurisdiction-rule tables live. Setting these URLs is one of the adaptation steps without which the cookbook will not work in production.